The `--transform` flag accepts a GJSON path, an expression for picking fields out of JSON, and the Anthropic CLI (`ant`) applies it to the Claude API response. Its scope on list endpoints depends on the output format. Normally the path runs against each item in the list. Combined with `--format raw`, it runs against the whole page instead.

```sh
ant beta:agents list --transform '{id,name}' --format jsonl
```

In this command the path keeps `id` and `name` from every agent returned.